**Q: I'd like to save my Claude limit reset for a busier stretch. Does it keep forever, and if not, where do I see the deadline?**

Don't count on keeping it indefinitely. A Claude limit reset is an occasional offer for eligible plans that restores usage, and one that you haven't used expires on the day and time listed on the offer. When your reset has an expiry, you'll find the date in Settings > Usage, at claude.ai/settings/usage. Saving it for later is fine as long as you use it before that date. Downgrading or canceling your plan before using the reset also makes it unavailable.